**Q: We have an old prototype pinned to a December 2024 alpha of the Anthropic Java SDK. Did anything break in January's alpha.7, and could it delete message batches?**

Yes on both counts. Version 0.1.0-alpha.7 of the Anthropic Java SDK, released on 2025-01-14, carried a breaking change: query params objects were switched to use the `QueryParams` type. If your prototype was written against an earlier alpha, such as 0.1.0-alpha.5 from 2024-12-17, review any code that handles query params objects when you upgrade past that version. The same release also added the message batch delete endpoint, so deleting a message batch through the Java SDK dates from 0.1.0-alpha.7.